Column headers are the sticking point for a designer building an admin screen at a coworking-space operator. Security records arrive with three similar-looking fields, and she can't tell which describes the setting, which the event and which the verdict.

These are Security posture activities from the Compliance API Activity Feed on Claude Platform, and two terms explain them. A security control is one recommended setting or practice. An attestation is a person's recorded statement about a control. The fields map onto those terms:

```json
{
  "control": "directory_sync_enabled",
  "action": "attested",
  "status": "accepted_risk"
}
```

- `control` names the security control.
- `action` says what happened to the attestation. Here `attested` means one was recorded for a control that had none.
- `status` is the attestation's value. Here `accepted_risk` means the control is not in place and the organization accepts the risk.